**Thinking blocks appeared in our responses the day we replaced Claude Opus 4.7 with Claude Opus 5. Nobody touched the PHP request, which has never included `thinking:`. What happened?**

The meaning of an omitted `thinking:` argument differs between those models. Claude Opus 4.7 and Claude Opus 4.8 treat its absence as no thinking. Claude Opus 5 has thinking on by default, so the identical Anthropic PHP SDK request now runs adaptive thinking, just as if you had sent `thinking: ['type' => 'adaptive']`. In that mode Claude decides dynamically when and how much to think.

Expect thinking blocks ahead of the text block in `$message->content`, and check each block's type before reading it. To get the old behavior on Claude Opus 5, send `['type' => 'disabled']`, which is accepted only at effort `high` or lower.